**Cheat sheet request: block types and fields inside Inference hooks `messages`.**

Inference hooks (Claude Enterprise only) send your AI security server a transcript in which each message has a `content` array. Blocks are told apart by `type`, and four types are documented:

| `type` | Fields |
| --- | --- |
| `text` | `text` |
| `tool_use` | `id`, `tool_name`, `input`, `tool_info` |
| `tool_result` | `content`, `is_error`, `tool_name`, `tool_use_id` |
| `attachment` | `file_name`, `media_type`, `size_bytes`, `text` |

`tool_info` says who runs or provides the tool. It appears only on tool call frames, which are sent before Claude's tool calls run in organizations with **Validate tool calls** on. Other block types may be added later, and your server must not reject a request because of one.